Claude Quickstarts, the GitHub repository anthropics/claude-quickstarts, is open to outside contributions. Its README welcomes two kinds of ideas: proposals for new quickstart projects and improvements to the quickstarts that already exist. Anyone with such an idea is asked to use one of two routes, either opening an issue or submitting a pull request. The repository itself is a collection of projects meant to help developers start building applications with the Claude API quickly.